A graduate student has a transcript, two recommendation letters and a personal statement saved as separate files. The application portal takes a single file, and she wants the statement to come first.

The Basic Docs plugin for Claude has a component for this, basicdocs-merge-pdf. Its marketplace listing says to use it when a person asks how to merge, combine or join PDFs. The merging happens on basicdocs.app/merge-pdf. According to the listing, the files are joined in the order the person chooses, the work is done in their browser, and the files are never uploaded. The student can ask Claude how to combine her PDFs, open basicdocs.app/merge-pdf, and choose the order she wants: the statement first, then the transcript, then the two letters.